The quality check for a Claude Skill is a side-by-side comparison. The user places Claude's result next to the example that was pasted into the skill and asks whether the structure is the same and whether the register (how the text reads) is the same. Whatever would still need fixing by hand points to a line worth sharpening in the skill itself.